Republishing an older set of plugin files as a new version needs no repackaging when the plugin is organization-owned and belongs to a `manual` marketplace in Claude Enterprise. The old archive must still meet the current upload requirements, and then it can be sent back unchanged. This works because the Plugins API serves each archive just as it was stored. The content-scan result has no effect on retrieval either, so versions kept from members remain open to admin inspection. The endpoint that supplies the archive is `GET /v1/organizations/plugins/{plugin_id}/versions/{version}/content`.